The 404 body `Local sessions are not available.` reports that the Claude Compliance API's local session endpoints are unavailable to your parent organization. Local sessions are those that run on users' machines, and the list endpoint is affected along with the others. The session ID in the request plays no part in this response. The condition can be temporary, and no key, scope, or setting on the customer side changes it.